**What deployment pause and deployment archive each block**

Deployment pause in Claude Managed Agents (beta) has a narrow effect: new scheduled runs stop, and manual runs are still allowed. Deployment archive ends the schedule permanently. Both act on future runs only, so a session that is already running carries on after either one. The same holds for archiving the agent itself, which does not stop its running sessions. Halting those takes a `user.interrupt` event.